`seeds.json` is the file from which `tfcompat`, the breaking-change tool in anthropics/terraform-provider-anthropic, takes provider settings that are valid only together. The AWS and Google Cloud settings are examples of this kind. Whenever a new setting of that sort is added to the provider, a seed should be added with it. The file is passed with the `-seeds` flag:

```sh
go run -C tools/tfcompat ./cmd/tfcompat -seeds "$PWD/tools/tfcompat/seeds.json" "$PWD/../old" "$PWD"
```